A router that handles both one-line questions and tangled multi-part requests does not need code that picks an amount of thinking for each message when it runs on Claude Haiku 5.5. That model judges for itself whether to think and for how long, and it behaves this way by default. The developer's control is the `effort` parameter, which sets the direction for how deep the thinking goes. This behavior is called adaptive thinking.